**How to Switch a Python Claude Agent SDK Agent Between Executive and Technical Styles**

An output style is a markdown file that sets how a Claude Agent SDK agent writes for one audience. These steps follow the Claude Cookbook's chief of staff agent.

1. **Place the style files.** Create one markdown file per style in `.claude/output-styles/` under the agent's working directory, for example `chief_of_staff_agent/.claude/output-styles/executive.md`.

2. **Select a style.** Pass a JSON string with the `outputStyle` key to the `settings` parameter of `ClaudeAgentOptions`.

3. **Load the definitions.** Add `setting_sources=["project"]`. The two parameters do separate jobs: `settings` names the style to use, and `setting_sources` is what makes the SDK read the style definitions from `.claude/output-styles/`. You need both.

This notebook cell puts the steps together:

```python
from claude_agent_sdk import ClaudeAgentOptions, ClaudeSDKClient

MODEL = "claude-opus-5-5"

messages_executive = []
async with ClaudeSDKClient(
    options=ClaudeAgentOptions(
        model=MODEL,
        cwd="chief_of_staff_agent",
        settings='{"outputStyle": "executive"}',
        setting_sources=["project"],
    )
) as agent:
    await agent.query("Tell me in two sentences about your writing output style.")
    async for msg in agent.receive_response():
        messages_executive.append(msg)
```

4. **Change the audience.** Open another client with the same `model`, `cwd` and `setting_sources`, and replace only the `settings` value with `'{"outputStyle": "technical"}'`. The chief of staff agent's technical style is detailed and implementation-focused, while `'{"outputStyle": "executive"}'` selects its executive style.

Sending the same question under each setting, as the cookbook does, lets you compare the two responses side by side.